**The edited replay, request three of the self-test**

The edited replay is the last request in the self-test of `drop_block_probe.py`, the Python probe for the Claude API's preserved-thinking check. It resends the `thinking` block minted in request one, but with the first user message changed, so the block no longer matches the conversation recorded in its signature. Exactly one entry is expected in `input_transformations`:

```text
{"type": "thinking_dropped", ...}   with   reason: "prefix_binding_mismatch"
```

On the Claude API, a diagnosis header should also name `pattern=first_message_rewritten`.